Tomás, a hobbyist who runs a birdwatching website, wrote a script that asks Claude to tidy up sighting notes through the API. He subscribes to Claude Max and worries that a busy migration season will swell his next subscription bill, so he has been running the script only a few times a week.

API usage in the Claude Console organization linked for monthly API credits is never charged to the subscriber's Claude plan. Those credits are offered for Max, Ultra, and Team plans, and however often his script runs in that linked organization, the usage doesn't land on his Max plan. To keep track of his credits, Tomás opens the Claude Console and goes to **Settings > Billing** in the linked organization, where all credits are listed with their amount and expiry date.